**Q: What JSON does a Claude Code `PermissionRequest` hook receive? I'm reusing my `PreToolUse` parser and it fails looking for `tool_use_id`.**

That field isn't sent. `PermissionRequest` hooks, which run when Claude Code is about to ask for permission to use a tool, receive `tool_name` and `tool_input` like `PreToolUse` hooks but without `tool_use_id`. For an MCP tool, the input also includes the `mcp_server` object. An optional `permission_suggestions` array can appear as well. A Bash request looks like this:

```json
{
  "session_id": "abc123",
  "transcript_path": "/Users/.../.claude/projects/.../00893aaf-19fa-41d2-8238-13269b9b3ca0.jsonl",
  "cwd": "/Users/...",
  "permission_mode": "default",
  "hook_event_name": "PermissionRequest",
  "tool_name": "Bash",
  "tool_input": {
    "command": "rm -rf node_modules",
    "description": "Remove node_modules directory"
  }
}
```

Command hooks read this on stdin, and HTTP hooks get it as the POST request body.